Agentic workflows that need response inclusion control should use the newest release of Claude Platform's web fetch tool. Other needs map to earlier versions that are also available: cache bypass together with dynamic filtering (code-based trimming of fetched content) is `web_fetch_20260309`, dynamic filtering alone is `web_fetch_20260209`, and basic fetch is `web_fetch_20250910`. The newest release, which supports dynamic filtering as well, is `web_fetch_20260318`, declared in a Python SDK request as:

```python
tools=[{"type": "web_fetch_20260318", "name": "web_fetch"}]
```